Renewal Watcher, a Claude Managed Agent template in anthropics/claude-for-legal, routes escalations by following the configured escalation matrix and does not make the escalation judgment itself. Its README puts it this way: "The matrix is a router, not a reviewer." A flagged playbook deviation may still be acceptable in context, and a term that was not flagged may still need attention. The agent recommends an action, while a lawyer decides whether to cancel, renegotiate or let a renewal run.